# How to Leave the legal-builder-hub Interview Unfinished and Complete It Later

The cold-start interview of the `legal-builder-hub` plugin (anthropics/claude-for-legal) writes a practice profile. Both the starter-pack recommendation and the auto-updater's filtering read that profile, so thin answers lead to a generic set of skills and specific ones lead to skills matched to your practice. There are three ways to stop short, and each leaves its own trace.

**To pause midway,** say "pause", "stop" or "let me come back to this". The skill tells Claude to save a partial configuration to `~/.claude/plugins/config/claude-for-legal/legal-builder-hub/CLAUDE.md` with this comment at the top:

```
<!-- SETUP PAUSED AT: [section name] — run /legal-builder-hub:cold-start-interview to resume -->
```

Unanswered fields get `[PENDING]` markers, which are distinct from `[PLACEHOLDER]`. Run `/legal-builder-hub:cold-start-interview` again and you are offered the choice to pick up where you stopped or start over. Questions you already answered are not to be asked again.

**To skip a single question,** tell Claude you want to skip it. The skill has Claude track each skip. Before the profile is written and a starter pack recommended, Claude is to list the skipped items and ask whether you want to fill any of them in now. The profile is never to contain silent gaps, so each placeholder should be a skip you confirmed on purpose. You can fill it later with `--redo`.

**To answer the minimum,** choose the quick start path. Claude is told to ask only your role and practice area(s) and to write `[DEFAULT]` markers on everything else. Later, run one of these:

```
/legal-builder-hub:cold-start-interview --full
/legal-builder-hub:cold-start-interview --redo <section>
```

Use `--full` for the entire interview and `--redo <section>` to repeat one part.